A small studio makes a crossword-clue generator, and the same test script runs in two places: on the lead developer's desktop while she tunes prompts, and in the continuous integration (CI) pipeline that checks every merge. She has been assuming that one credential should cover both.

Claude Platform asks her to pick a credential by where the code runs, so the two places get different answers. On her own machine, she signs in with the CLI, the `ant` command-line tool. For the CI pipeline, the method is Workload Identity Federation, which is also the choice for a server that has an identity provider. If the studio later deploys the generator on such a server, it authenticates the way the pipeline does. A Developer API key is for the leftover cases in which neither method works, such as a tool that needs a key.